**Q: When someone changes an org setting in Claude, what does that look like in the Compliance API activity feed? I need the before and after values.**

Call `GET /v1/compliance/activities` and look in `data` for `ClaudeOrganizationSettingsUpdated` activities. Each one carries an `updates` array. An entry in that array names the changed organization setting in `type`, and gives the value before the change in `previous_value` and the value after it in `current_value`. A single entry looks like this:

```json
{
  "type": "artifact_public_browsing_enabled",
  "previous_value": false,
  "current_value": true
}
```

Both value fields are optional and nullable, so your parser should accept an entry where either is missing or null. Check what null means for each setting. For `connector_requests_opted_in`, a null `previous_value` means the organization had never opted in or out.